**Troubleshooting questions for the OpenShell sandbox quickstart**

These answers cover the NVIDIA OpenShell self-hosted sandbox for Claude Managed Agents in anthropics/claude-quickstarts, where `./start.sh` polls for work and `on-work.sh` creates one sandbox per session.

*Why does `./start.sh` stop with `set ANTHROPIC_ENVIRONMENT_KEY in .env and uncomment the line`?*
The key line in `.env` is commented out or empty. Running `grep -c '^ANTHROPIC_ENVIRONMENT_KEY=.' .env` tells you which state you are in without exposing the key: `0` is unset and `1` is set.

*Can Claude add the key?*
The `openshell-sandbox` setup skill tells Claude that it cannot do this step for the user. The user mints a key in the Console under Environments, `quickstart-self-hosted-sandbox-openshell-env`, Keys, then runs `cp .env.example .env`, uncomments `ANTHROPIC_ENVIRONMENT_KEY=` and pastes the key in.

*Is `stream disconnected; reconnecting` an error?*
One such warning roughly ten seconds in is normal. After each start, OpenShell reloads its settings at about that point and closes open connections. Its log records the event as `DENIED api.anthropic.com:443 [reason:L7 tunnel closed ... because policy changed ...]`, and despite the word `DENIED` that line is not a refusal.

*Why did the sandbox stop by itself?*
About a minute after the last `dispatched tool` line, the worker prints `session idle after end_turn; stopping` and `on-work.sh` stops the sandbox. A healthy session ends this way.

*What if `on-work.sh` exits non-zero?*
The work item is never retried, so that session remains stuck. Resolve the problem it logged and create a new session.

*What does `ControlSupervisorStartFailed` mean?*
When it comes with an exit about 15 seconds after the `(creating)` line, the cause is rootless Docker.